A ready-made legal artifact, as presented in Anthropic's webinar "How legal teams can get started with Claude," is an interactive tool built for a specific task. Playbook review and a citation check are the two tasks given as examples. A user opens the artifact, tries its built-in example, then adds their own documents and shares it with colleagues.